**The cheaper way to delegate a task that needs the same context in Claude Code**

For a task that requires the same context as the current Claude Code conversation, the lower-cost worker is the one whose first request can reuse the parent's prompt cache. That reuse is possible when the system prompt and tool definitions match the parent's exactly, which is the case for a fork, the subagent type that inherits the full conversation. A fresh, non-fork subagent keeps its own separate cache. The saving is specific to tasks needing that shared context.